Bringing files or folders into a chat from VS Code's Explorer takes a right-click: the selected items are @-mentioned through the menu entry "Claude Code: Add to Chat". Searching for files by @-mention also became faster in large workspaces, provided `rg` is on the `PATH`, though typos are tolerated less and ranking is much like the terminal's. Both updates reached VS Code in Claude Code 2.1.327.